An interior-design studio's web tool drafts room briefs with `claude-opus-5`. For the visionOS version, a developer begins a Swift lookup table that pairs each model ID with the request options that the model accepts.

Claude for Foundation Models, the beta Swift package for Apple's Foundation Models framework, makes that table unnecessary for its compiled-in models. Each `ClaudeModel` constant mirrors an API model ID, so the studio's `claude-opus-5` is written `.opus5`:

```swift
let model = ClaudeLanguageModel(
  name: .opus5,
  auth: .apiKey(ProcessInfo.processInfo.environment["ANTHROPIC_API_KEY"] ?? "")
)
```

The constant also carries the model's capabilities, meaning what it accepts: sampling parameters, effort levels, adaptive thinking, structured output and image input. The package reads them to decide which request fields to send, since a field that the model rejects is a hard error.